Zebra BI is a plugin listed in the Claude marketplace. It bundles the Zebra BI MCP connector together with the skills that put the connector to work. According to its listing, the plugin produces interactive charts and tables of business data in the style of IBCS, the notation that Zebra BI visuals follow, along with variance explanations and data stories.